The lead-triage skill in Anthropic's small-business plugin begins by pulling contacts from HubSpot. It fetches those whose `lifecyclestage` is `Lead` or `MQL` and whose `hs_lead_status` is not `Unqualified`, using the field list in reference/hubspot-scoring.md. HubSpot may be unavailable because it is not installed, not connected or erroring. In that case the skill tells Claude not to stop, but to say so plainly, ask for a CSV export or a rough pasted list, and score that instead.